**Don't plan on moving the bucket later**

A plan to try a bucket in one Claude Platform organization and then hand it to another rests on an unsafe assumption. The first time a workspace uses the bucket, it is bound to that workspace's organization, and you should regard the binding as something that lasts for good. This is how customer-owned storage behaves with Enterprise Frontier Safeguards, which is in beta.